A flash-sale shop generates product blurbs through the Claude API and lists backup models on every request. On launch day, rate limit and overload errors reach the application anyway. The developer had deleted the retry loop, expecting the backups to absorb any failure.

The `fallbacks` field belongs to server-side fallback, a beta feature (header `server-side-fallback-2026-07-01`) with one trigger: a refusal from a safety classifier. A request that is rate limited, or that meets an overloaded model, does not move to another model in the list. The error is returned to the caller.

The shop needs its ordinary retry handling back for rate limit and overload errors. Server-side fallback can stay enabled alongside it to deal with classifier refusals.